Update Session is the beta Claude Managed Agents endpoint on Amazon Bedrock that modifies an existing session. Its path parameter `session_id` is the unique identifier of the session to update.

```
POST /anthropic/v1/sessions/{session_id}
```

The request body has four parameters, all optional: `agent` (agent configuration changes), `budget` (the spend ceiling), `metadata` (metadata changes) and `title` (a human-readable name). A successful call returns a `BetaManagedAgentsBedrockSession` object, which represents a Managed Agents session on Amazon Bedrock.